`region_not_supported` belongs to the HTTP 400 errors in the Claude API beta reference. It is returned when the request names a region code that the control does not take from this organization. The field in question is named in the message, and the details are a `BetaRegionNotSupportedErrorDetails` object:

```json
{"error_code": "region_not_supported"}
```